**A federation rule outside the default workspace**

By default, the setup component for MCP tunnels on Claude Platform (research preview) works in the organization's default workspace, and a tunnel that it creates on its own ends up there. A federation rule, the `fdrl_...` object used for Workload Identity Federation, may be scoped to a different workspace. Such a rule calls for one extra variable holding a `wrkspc_...` value, which also becomes the home of an auto-created tunnel:

```bash
export ANTHROPIC_WORKSPACE_ID=wrkspc_...
```